**Sending a refused request to a second model**

A developer runs a novel-drafting app on claude-opus-5-6. When the model refuses a scene, her code resends the long manuscript to another model as a brand-new request, and nothing connects it to the first attempt.

Fallback credit, a beta feature of the Claude API, makes that connection. She sends the beta header `fallback-credit-2026-07-01` on her Messages requests. A refusal can then carry a credit token in `stop_details.fallback_credit_token`, and the retry on a permitted fallback model redeems it through the request field `fallback_credit_token`.

The supported models are claude-fable-5-2, claude-mythos-5-2, claude-fable-5-1, claude-mythos-5-1, claude-fable-5, claude-opus-5-6, claude-opus-5-5, claude-opus-5, claude-sonnet-5-6 and claude-sonnet-5-5. Not every refusal includes a token, so her code checks for `null` before choosing how to retry.